Two engineers at a game studio search Slack on the same afternoon. Diego's topic, build failures, has come up hundreds of times, and he dreads a wall of results. Hana's topic is an old audio tool whose name she may be misremembering, and she expects to find nothing.

The `find-discussions` command in the partner-built Slack plugin, from Anthropic's knowledge-work-plugins repository, has an instruction for each case. For a crowded topic like Diego's, it limits output to the top 5-10 most relevant discussions, with the stated aim of keeping results manageable.

For an empty search, it tells Claude to suggest alternative search terms or broader queries that the user could try. If Hana's search finds no results, Claude is directed to offer her other wordings or a wider query for her next attempt.